**I want my Managed Agents agent to handle Word and PowerPoint files. Do I have to look up some generated ID for Anthropic's document skills first?**

No lookup is needed. Claude Managed Agents references Anthropic's pre-built skills, which cover common document tasks, by name. In the agent's `skills` array, set `type` to `"anthropic"` and put the skill's name in `skill_id`: `"docx"` for Word, `"pptx"` for PowerPoint, `"xlsx"` for Excel or `"pdf"` for PDF. In Python, this goes into the beta call `client.beta.agents.create()`:

```python
skills=[
    {"type": "anthropic", "skill_id": "docx"},
    {"type": "anthropic", "skill_id": "pptx"},
]
```

IDs such as `"skill_abc123"` belong to custom skills, which your organization creates through the Skills API and references with `type: "custom"`.